The `/workspace` volume holds a session's files in self-hosted Claude Managed Agents on Kubernetes and Docker Compose, and every session gets its own. The volume outlasts an individual sandbox. When a session goes idle its sandbox stops, and the next sandbox for that session finds the same files in `/workspace`.